When the machine hosting a session goes away, Mei's mobile client spins until a heartbeat timeout expires and then shows a vague "connection lost" notice. She wants a faster and more informative message.

The TypeScript Agent SDK defines `SDKWorkerShuttingDownMessage` for this case, with `type: "system"` and `subtype: "worker_shutting_down"`. It is emitted on graceful worker teardown so that remote clients can show why the worker exited without waiting for the timeout. Its `reason` is a short snake_case string chosen by the host CLI, for example `"host_exit"` or `"remote_control_disabled"`.

One trap matters: a resumed session replays past instances of this message. Mei's client should act on it only while streaming live and ignore the replayed copies. Otherwise, reopening an old session would announce a shutdown that is long over. Because the message covers graceful teardown, her timeout still serves for other exits.